Shortening a transcript while keeping the latest turns word for word alters the history that those turns' thinking blocks were signed against. Claude API models with preserved thinking, for example Claude Mythos 5.2, notice the difference and either lose the reasoning or fail the request. Compacting in the background has the same problem: neither approach comes with a natural way to work by appending alone. One beta changes that for both, where the model and platform support it. It provides on-demand compaction and is named `compact-2026-09-04`.